Marcus, a technical writer, previously used his company's third-party version of Claude on his laptop. He built several skills there and set up a few local tool servers, and he was about to copy each one over by hand.

Settings > Import in Claude Desktop handles both. Version v2.31226.0 (2026-10-08) added skills and local MCP servers to it. MCP (Model Context Protocol) is an open standard, and a local MCP server runs on the computer with a command and settings. The addition applied where importing this computer's third-party history is on.

The two kinds were treated differently. Skills saved in Claude (third-party) uploaded to the user's own skills automatically. Local MCP servers could be added and started only after the user confirmed the command and settings each one runs with. Marcus therefore reviews and confirms each server, while his skills need no such step.